A general counsel has two minutes between calls and wants one thing from a vendor contract review: whether the company can sign.

The memo template in the vendor-agreement-review skill of Anthropic's claude-for-legal repository puts that answer in its first section:

```markdown
## Bottom line

[Two sentences. Can we sign this? What has to change first?]

**Issues (legal risk):** [N]🔴 [N]🟠 [N]🟡 [N]🟢
**Issues (business friction):** [N]🔴 [N]🟠 [N]🟡 [N]🟢

**Approval needed from:** [name]
```

Claude is to write two sentences covering whether the agreement can be signed and what must change first. Issue counts follow by severity color, with 🔴 marking critical issues, and they are tallied separately for legal risk and for business friction. The last line names whose approval is needed. The skill's quality checks require a named approver rather than "escalate to legal."